Taking out the agentic step "statistically significantly decreases the output accuracy of questions" relative to the full agent system, according to controlled studies run by FutureHouse. The explanation offered is that work with literature or many data sources is often nonlinear: forming a subhypothesis, judging information quality and perhaps searching differently is beyond a linear workflow. FutureHouse's Skarlinski, who made this argument, called the process "fundamentally agentic."